**Q: I came across Taktile in the Claude marketplace and have never heard of it. What is it, and who uses it?**

Taktile's listing in the Claude marketplace on claude.com describes it as "the AI decision platform for financial services." According to that listing, four kinds of teams use it: credit, fraud, onboarding and compliance. Those teams build, run and monitor automated decisions in Taktile, and the logic behind those decisions can include AI models and Taktile Agents, which are Taktile's own agents. The marketplace entry itself is for a connector that brings your Taktile workspace into Claude, so Taktile is the platform and the plugin is the link to it.